An engineer who runs automated test jobs on Linux has two questions about failure modes. If the host refuses to set up the inner isolation, does the job quietly run with less protection? And can a job attach a debugger to the process that supervises it?

Anthropic Sandbox Runtime (srt) answers no to both. On Linux, a binary called `apply-seccomp` creates a nested user+PID+mount namespace, acts as PID 1 inside it, and launches the user command under a seccomp syscall filter.

If nested namespace creation fails, `apply-seccomp` aborts. It does not continue without isolation, so her job stops instead of running that way.

As for the supervisor, the inner PID 1 sets `PR_SET_DUMPABLE=0`, so it is not ptraceable: the sandboxed command cannot attach to it with `ptrace`.